**Q: My StoreConnect pages feel sluggish and I can't tell which part of the template is to blame. Is there something in the StoreConnect Agent Skills plugin that helps me dig in?**

The skill meant for this is `storeconnect-debug-performance`, part of the StoreConnect Agent Skills plugin in the Claude marketplace. Its purpose is to instrument and speed up StoreConnect Liquid, the template code of a storefront. For seeing what a template does, it covers the web Console, the debug and timer tags, and drop and record introspection. On speed, its topics include cache key design and invalidation, as well as the cost of collections and pagination.